Native projected service-account tokens are the credential available to a Kubernetes cluster without SPIRE that needs to reach the Claude API, and the route that uses them is WIF (Workload Identity Federation) with Kubernetes. Where SPIRE Agent is present, the machine type does not matter: a pod, a virtual machine or a bare-metal host can present a SPIRE-issued JWT-SVID, a signed workload identity token. That second route is WIF with SPIFFE.